Hannah, a technical writer, uses a Claude Code plugin meant to act after Claude changes a file. She can't see whether it does anything, so she has been comparing files by hand after each change.

The debug log answers the question directly. The plugin's action is a hook, a command run on an event, here `PostToolUse`. To confirm that it runs:

1. Turn on debug logging.
2. Trigger the event on purpose. For a `PostToolUse` hook, ask Claude to edit a file.
3. Open the debug log and look for the hook.

A hook that ran shows up in the log with its exit code. This test follows the checks on the hook's definition: an exact, case-sensitive event name and, for a tool event, a `matcher` that matches the tool name.